No verdicts are requested during a certain state of Inference hooks in Claude Enterprise: prompt checks, tool call checks and beta file checks all stop reaching the AI security server together. Each inspected request then follows the organization's **Failure handling** choice, and an organization that picked **Block the request** keeps its users blocked for as long as the state lasts. That state is a tripped circuit breaker, caused by sustained failures on the server's side, and only a reset of the breaker ends it.